**One free afternoon on a work trip**

A sales engineer has a few spare hours after a client meeting in an unfamiliar city. He wants to compare his options quickly by what they cost and how long they take.

With the Civitatis plugin from the Claude marketplace, he asks about the city by name. The reply is an interactive carousel, a row of items he can move through, made up of top-rated activities. It shows prices, duration and categories, which are the details he needs to judge what fits before his evening flight.

If the selection is too broad, he can filter it by type. Available types include walking tours, museums, food experiences and free tours, among others. Since he would like to eat well and see a neighborhood, he narrows the carousel to food experiences and checks the durations.